**Q: I want Claude to control a desktop from my TypeScript app. Does the Anthropic SDK come with something that moves the mouse and takes screenshots?**

No, the Anthropic TypeScript SDK ships no desktop driver. What it offers, among its beta helpers, is support for the computer toolset `computer_toolset_20260801`. That toolset is a single entry in `tools[]`, and it gives the model a whole family of desktop tools such as `screenshot`, `left_click` and `type`. The SDK's identifiers call these individual tools "members". You supply the part that touches the machine by subclassing `BetaAbstractComputerToolset20260801` and implementing the tools your backend supports:

```ts
import { BetaAbstractComputerToolset20260801 } from '@anthropic-ai/sdk/helpers/beta/toolsets';

export class MyDesktop extends BetaAbstractComputerToolset20260801 {
  // override the tools your backend supports
}
```